A procurement specialist always checks that the drawing attached to a quote request is the latest version. The sheet of supplier requirements, though, he copies from last year's request for the same part, and he wonders whether that shortcut carries any risk.

It does, according to the supplier-quote-request skill of the Claude for Manufacturing plugin. That sheet is the quality clause list, the set of requirements a supplier must meet to be allowed to ship the part, and the skill tells Claude to quote against it at its current revision. A superseded clause list produces bids that are not valid, in exactly the way a superseded drawing does. The skill adds that this error is far less likely to be noticed than an outdated drawing, "because nobody reads the clause list twice."